Before her group installs anything new, a research software engineer keeps an inventory of what each add-on lets Claude call. A scientist has asked for Synthesize Bio, the Claude marketplace plugin that generates and analyzes gene expression data from a "virtual human," so she needs its exact tool names. The Synthesize Bio plugin provides six tools:

```
resolve_sample_metadata
analyze_gene_expression
get_analysis_results
get_saved_analysis_report
annotate_genes
get_counts_data_url
```

Three of the six names begin with `get_`: `get_analysis_results`, `get_saved_analysis_report` and `get_counts_data_url`. The other three are `resolve_sample_metadata`, `analyze_gene_expression` and `annotate_genes`. She copies all six into her inventory under Synthesize Bio and notes that account registration is at https://www.synthesize.bio/.